When `HTTP 401 Unauthorized` appears in the tunnel client's log for an MCP tunnel in Claude Enterprise, look up the token's status on the tunnel's page, which an Owner opens from **Organization settings > Tunnels** in claude.ai. Then replace the connect token. If what you had stored was really a setup token or another kind of key, that credential remains valid. Find out whether anything else uses it before you revoke it, because revoking cuts those uses off.